A journalist covering digital finance has a question about on-chain trading activity and a deadline in a few hours. She doesn't want to export data from one program, clean it in a second and examine it in a third.

The Allium connector, listed in the Claude marketplace, fits this kind of work. It lets users query and analyze blockchain data inside Claude, and its listing describes the path as going "from question to analysis in one conversation." The journalist adds it from its marketplace page with the Add to Claude button. She can then type her question in ordinary language, such as the listing's own example, "Compare DEX volume across chains this month," and continue the analysis in the same chat.